A developer at an interior-design firm is building a viewer for past Cowork sessions, where designers often share room photos and PDF catalogs. Laptop sessions show bracketed stand-in text where pictures were, and cloud sessions show nothing at all.

Both results are expected from the Compliance API, whose Claude Enterprise session transcripts never return raw file bytes. The two endpoint families handle non-text content differently:

- **Local sessions** (users' machines) replace each image, PDF, or other binary or structured block with a placeholder `text` block, for example `[image content not shown]`, with `truncated` set to `true`.
- **Remote sessions** (the cloud) omit non-text blocks.

The viewer can draw a "not available" tile for each local placeholder. For remote sessions it has no such block to render, and in neither case can it rebuild the photo or PDF from the transcript.